**Unrecognized block `type` values in Inference hooks**

A content block whose `type` your AI security server doesn't recognize is a forward-compatible addition to the Inference hooks protocol. The only field such a block guarantees is `type`. Your policy may inspect whatever other fields are present, but it must not reject the request because the type is unfamiliar. The described types are `text`, `tool_use`, `tool_result`, and `attachment`. Inference hooks send conversation transcripts to your server for an allow or deny verdict and are available only to Claude Enterprise organizations.